A developer runs a competitor price-monitoring agent on Claude Managed Agents. She wants only her backend to be able to create agents and start sessions, and she hopes that the same setting will also limit which websites the agent reaches while it works.

IP allowlisting, in beta for Claude Platform organizations, meets the first goal only. The allowlist is a list of trusted IP ranges, and it covers requests to the Managed Agents endpoints for Agents, Sessions, Environments, Vaults, and Memory stores. It applies to calls made with an API key and to calls made with a Workload Identity Federation token. Listing her backend's public address keeps unlisted networks from calling those endpoints.

The agents themselves fall outside the allowlist. It has no effect on any networking in the Claude Managed Agents runtime, so it won't restrict the sites that her agent contacts.